An insurance-quote explainer runs on Claude Opus 5.6 and keeps Claude Sonnet 5.6 configured as a backup. The backup carried heavy traffic during a load test months ago and has been idle since. The team assumes it can take the full load at a moment's notice, while one engineer fears it would accept nothing.

Neither view matches how ramp limits work on the Claude API. A ramp limit caps how fast an organization's token usage on a model can grow, and each model has its own. After a period of lower usage it comes back down, so the old test peak can't be relied on. It never falls below a starting amount, even for a model with no recent use.

That starting amount varies by model and can change, so the team shouldn't hard-code it. The switchover should move heavy traffic to the backup gradually.